**Scheduled tasks in the sidebar**

The sidebar in Claude Desktop on third-party (3P) gives each scheduled task in the Claude tab that is turned on its own row. A scheduled task is a prompt that the app runs in a new session at each scheduled time. The row is marked when the task's latest run failed, is waiting for the user, is unread, or is running. Users can therefore see how the run went without opening it.